Hana is building a desktop client that lists everything connected servers offer. She wrote one helper for all labels: show `title` if it exists, otherwise show `name`. It works for files, yet one server's tools appear under their internal identifiers even though the author supplied friendly wording elsewhere.

Her helper misses an exception in the Model Context Protocol (MCP) 2026-07-28 schema. The general rule is that `name`, the identifier meant for programmatic use, should be displayed when the human-readable `title` is absent. That is right for a `Resource`. For a `Tool`, however, `annotations.title` should be given precedence over `name` if it is present.

So when Hana's helper handles a `Tool` that has no `title`, it should check `annotations.title` next and fall back to `name` only when that is missing too. Her logic for resources stays as it was.